Helen administers Claude Code for her company. She posts reminders in team chat about whom to ask before installing a plugin, but people rarely have them in mind when they install one. Some of the company's plugin marketplaces also sit in folders on disk, and she wants to restrict those as well.

Two controls from Claude Code 2.1.69 (March 5, 2026) fit. The first is `pluginTrustMessage`, placed in managed settings. It appends organization-specific context to the plugin trust warning shown before installation, so Helen's reminder appears at the moment someone is about to install.

The second is `pathPattern`, added to `strictKnownMarketplaces`. It matches file and directory marketplace sources by regular expression and works alongside `hostPattern` restrictions. Helen writes a regex for her marketplace folders in `pathPattern` and keeps any `hostPattern` restrictions she already has.